At a furniture retailer, a marketing director reads every product description that an agent produces, because some miss the company's tone and others skip required details. She would like to stop reviewing each attempt herself, but she doubts that something as subjective as tone can be checked automatically.

Outcomes, a feature of Claude Managed Agents in which an agent works toward a developer-written rubric, lets agents check their work against a bar and self-correct until the output is good enough, without a human reviewing each attempt. The bar can be a structural framework, a presentation standard, or a set of requirements. Anthropic says outcomes is particularly useful for tasks that require attention to detail and exhaustive coverage. It also says the feature works for subjective quality, such as whether copy matches a brand voice or a design follows visual guidelines. Outcomes was in public beta as of May 19, 2026.